**What should I suspect when the server chart deploy errors out during a restore, yet nothing looks wrong with the servers themselves? Self-hosted Claude Managed Agents, Kubernetes.**

Check the dispatcher's environment key. The dispatcher is the component that manages sandboxes, and its key might be newer than the backup that you restored. A restore returns environment keys to their state at backup time, so any key created later is gone from the database.

The symptom to match is this command failing although the servers are ready:

```bash
helm upgrade cma-server kubernetes/server/chart --namespace cma-server -f cma-server-values.yaml --wait
```

A newer key is a possible cause and not a certainty, so verify whether the dispatcher's key was created after the backup.